The AI Companion controller in the Zoom Meeting SDK, which reports AI Companion status and available features in embedded meetings, carries a different name on each native platform. The partner-built Zoom plugin for Claude lists them in its AI Companion reference:

| Platform | Controller |
|---|---|
| Android | `InMeetingAICompanionController` |
| iOS | `MobileRTCAICompanionController` |
| Windows | `IMeetingAICompanionController` |
| macOS | `ZoomSDKMeetingAICompanionController` |

Web is the exception. Its support is described as limited and settings-based.